While tidying an internal wiki, a security program manager finds the list of connectors approved for the company's coding agent and sees that nobody has looked at it since the approvals were granted. She needs a schedule and a checklist. The connectors are MCP servers, which link Claude Code to external data sources and tools through the Model Context Protocol. Anthropic's guide "Scaling agentic coding across your organization" recommends regular security audits in the form of quarterly reviews of all approved MCP servers. Each review checks for security updates, vulnerability reports, and changes in vendor security practices. The guide also says to maintain an integration lifecycle that includes deprecation plans for tools that don't meet evolving security standards, so her schedule needs both a review every quarter and a plan for retiring servers that fall short.